Asked to justify a small scheduling tweak, the developer of a mobile game's crash-report sorter looks for dollar figures on when to make cache-breaking changes in a Claude session.

Anthropic measured this on long issue-triage sessions with an earlier Claude model that does not run the prefix check. The sessions began at low effort, then switched to default effort and added one tool.

| When the changes were made | Cost per session |
| --- | --- |
| First request after compaction | $0.75 USD |
| Request that triggered compaction | $0.92 USD |
| Mid-session | $0.95 USD |

Accuracy stayed within run-to-run noise. Sessions with no changes cost $0.81 USD, but they are not a like-for-like baseline: they ran at default effort throughout, and two of them compacted a second time.

On a model that runs the prefix check, the tool should be added in a message through add, remove, or turn off tools (beta), since a `tools` edit can return a 400 error.